**Q: Two admins edit the same Claude Tag Bundle over the API at nearly the same time. Who wins? And why would a Bundle update come back 400?**

The later of two updates wins. That rule holds for three endpoints in the Claude Tag part of Anthropic's beta Organization API:

```
POST /v1/organizations/claude_tag/bundles/{bundle_id}
POST /v1/organizations/claude_tag/bundles/{bundle_id}/plugins
POST /v1/organizations/claude_tag/bundles/{bundle_id}/repositories
```

These are Update Bundle, Update Bundle Plugins, and Update Bundle Repositories. If both admins replace the Plugin list, for example, the list from the later request is the one the Bundle holds.

One documented cause of a 400 on all three endpoints is where the Bundle is managed. Some Bundles are managed in claude.ai, and an update of one of those returns 400.